**Q: Claude asked my `read_file` tool for a path that doesn't exist, and it requested two other files in the same response. How do I send all that back?**

**A:** Answer every `tool_use` block with its own `tool_result`, then return the set together as the content of one `user` message. Anthropic's Python quiet-agent example (a beta pattern on the Claude API) fills in `tool_use_id` from the block's `id`, plus `content` and `is_error`. An unknown path gets `File not found: {path}` as content, with `is_error` true. `FILES` is a dict from paths to file text.

```python
results = []
for block in response.content:
    if block.type == "tool_use":
        path = str(block.input.get("path"))
        results.append(
            {
                "type": "tool_result",
                "tool_use_id": block.id,
                "content": FILES.get(path, f"File not found: {path}"),
                "is_error": path not in FILES,
            }
        )
messages.append({"role": "user", "content": results})
```